**`session.usage` event (Claude Managed Agents, beta)**

`session.usage`, typed as `BetaManagedAgentsSessionUsageEvent`, is one of the events that List Events (`GET /v1/sessions/{session_id}/events`) returns in the beta Claude Managed Agents API. Each one is a periodic snapshot of how much the session has used so far and of its tracked list cost. The event has an `id`, a `processed_at` timestamp marking when the snapshot was taken, and a `usage` object with the cumulative figures. An optional `budget` field shows the budget configured on the session at that moment, and it is null when the session has no budget.